**Q: I'd assumed Canva's AI assistant program grew up from the grassroots, with leadership staying out of it. Is that how it went?**

No. When Canva began formalizing and expanding its AI assistant tooling in mid-2024, it followed a top-down philosophy driven by its founders. According to Anthropic's customer story about Canva, the aim was to empower the workforce through familiarity with the technology, an approach that differed from a traditional technology rollout. Samantha Garrett, who heads Canva's internal AI Solutions team within the IT Department, described the company's responsibility this way: "We knew it was up to us to give our team the space and time to test, learn and discover what good prompting looks like."